A workflow run that fails in the Claude Managed Agents beta produces two events in a fixed order. Before `workflow_run.status_ended` arrives, the session's stream delivers `workflow_run.error` with the same error in its `error` field (`Error` in C# and Go). That event type also covers a start refused by the server. Handlers should therefore allow for a missing `workflow_run_id`: with no run created, it is `null`, seen as `""` in Go, `nil` in Ruby, `None` in Python and `Optional.empty()` in Java. These events apply to agents with dynamic workflows turned on.